The `scribe` skill in the Zoom plugin for Claude reported timings from a deployed sample of Zoom AI Services Scribe fast mode, the synchronous single-file transcription call. A ~17.2 MB MP4 completed in about 26 seconds, and a ~38.6 MB MP4 in about 26–37 seconds. A ~59.2 MB MP4 finished in about 32–34 seconds on the backend. Some browser requests at ~59.2 MB still surfaced as a frontend `504`, even though backend logs later showed `200`.